**Q: Quick hack: can I paste a third-party API key into my Managed Agents system prompt, or a user message, so the agent can use it? I figure it drops out once the context is compacted.**

Don't do it. Claude Managed Agents stores prompts and messages in the session's event history, returns them from `events.list()`, and includes them in compaction summaries. A secret placed there is durably persisted and readable via the API for the life of the session.

Two alternatives fit. In cloud environments, use a vault `environment_variable` credential: the agent's shell sees an opaque placeholder, and the real secret is substituted at egress. Otherwise, such as on self-hosted sandboxes, declare a custom tool and have your own process make the authenticated call, returning the output as `user.custom_tool_result`.